# Lab Notebook: Raising Accuracy on an Invoice-Totals Agent

Notes from a `/claude-api hillclimb` session, the workflow that edits a Claude-powered app round by round against a fixed eval. The numbers are this project's own.

**Setup.** Target: accuracy. Guardrail (a metric that must not regress outside noise): latency. I considered "one round at a time", which is the option for steering each change, and "N rounds", which reports after a typed count and asks whether to continue. I took the recommended "until plateau" with K = 3 and delta = 2 points. That choice also fixes when the loop checks in, and it runs on its own until then.

**Diagnosis.** The app keeps its production model under test. A stronger model reads the transcripts and proposes edits. The two roles need not share a model, and the stronger reader is often worth it.

**Round 1.** Reworded the system prompt section on rounding. Gain: 1 point, under delta.

**Round 2.** Added another paragraph of instructions. Gain: 0.5 points. That makes two flat rounds, which is too few to call a plateau, so the loop continues.

**Round 3.** No new prose this time. The proposal was a small helper script for summing line items plus one worked example. Proposed changes can be scripts, code snippets or examples whenever those would guide the model better than more instructions. Gain: 6 points, which breaks the run of flat rounds.

**Rounds 4 to 6.** Gains of 1, 0 and 1.5 points. Three consecutive rounds below delta meet the rule, so the loop stopped and reported. Had latency regressed outside noise in any round, the loop would have stopped there.